**How the self-hosted Agent Proxy's binary is downloaded**

The self-hosted Agent Proxy has its own Claude Code, and on a VM or in Kubernetes that Claude Code downloads the proxy's binary from the Anthropic API. On a VM, this Claude Code is itself installed and updated from `claude.ai` and `downloads.claude.ai`. The proxy's `doctor` command tests, as one of its checks, whether it can reach `downloads.claude.ai`.